Sam switched off Claude's self-written notes from inside a background session in Claude Code to run an experiment. When he tried to restore them, the control in `/memory` showed this:

```text
off · can't be turned on here; use a session started outside Claude Code
```

The auto memory toggle works in one direction only in two kinds of session: a background session, and a session launched by another Claude Code session, for example when Claude runs `claude` through its Bash tool. In those places it can disable auto memory but not re-enable it.

Sam's way out is to open his own terminal, run `claude` directly, type `/memory` in that session, and turn the auto memory toggle back on there.